**Q: We want to track how many people actually use Claude Science each day, week and month. Is there an API for that?**

Use Get Activity Summaries (`GET /v1/organizations/analytics/summaries`), which is open to Claude Enterprise organizations with an API key that has the `read:analytics` scope. Each day's entry can carry three counts of users with Claude Science activity: `science_daily_active_user_count` for the requested day, `science_weekly_active_user_count` for the 7-day rolling window, and `science_monthly_active_user_count` for the 30-day rolling window. The weekly and monthly values are rolling windows, not calendar weeks or months. All three fields are omitted from the response while the per-product breakdown is not enabled for the organization.